The limit of two certificate authorities (CAs) on a Claude Enterprise MCP tunnel counts expired certificates that haven't been revoked. When **Certificates** lists two unrevoked entries, take the first case that matches. If a replacement is partway done and setup didn't stop at the limit, continue it with the old fingerprint from your records and make no room. If two clusters or first hosts each use one of the CAs, remove one install. In any other case, revoke an unused certificate.